A data engineer maintains a nightly Python job that fetches news photos by link and asks Claude to caption them. Some links have gone dead, and she notices her code encodes whatever the server returns, which for those links is an error page and no photo at all.

One line from the Claude Cookbook image tutorial (March 3, 2024) addresses this. After downloading with `httpx` and before converting the bytes to base64 for the Claude API, it calls `raise_for_status()` on the response. A failed download then fails loudly, and the error page is never encoded as if it were the image:

```python
import base64
import httpx

image_response = httpx.get(IMAGE_URL, follow_redirects=True)
image_response.raise_for_status()  # fail loudly instead of base64-encoding an error page
IMAGE_DATA = base64.b64encode(image_response.content).decode("utf-8")
```

Order matters here: the check sits between the download and the encoding, so `IMAGE_DATA` is built only from a response that passed it.